**IT sent a new token: what happens to my Outlook chats?**

An executive assistant typed his company's gateway token into Claude for Outlook months ago. Today IT announces that the token has been rotated and sends a replacement. He waits for the add-in to pick it up, and nothing changes.

Gateway tokens entered manually in the UI of a Claude Office add-in (Excel, PowerPoint, Word or Outlook) do not refresh automatically. When such a token rotates, the user signs out and signs in again with the new one. He should know the cost first: signing out deletes saved Claude for Outlook conversations.

His IT team can prevent a repeat by supplying the LLM gateway configuration from a bootstrap endpoint, which the add-in calls to obtain tokens. That endpoint keeps the token current, so users don't have to sign out at rotation time.